# Choosing when to split Claude organization analytics by product

Organization analytics endpoints in the Claude API label a row's surface with a `product` value. The labels are the canonical Cost & Usage product names: `chat`, `claude_code`, `cowork`, `office_agent` and `chat_cowork_unified`. The last one stands for Chat and Cowork unified, meaning Cowork's features inside claude.ai chat. Which labels you can see depends on the endpoint.

**You want plugin usage per surface.** Call Get Plugin Usage (`GET /v1/organizations/analytics/plugins`) with `group_by[]=product`, since the `product` field appears only when the request groups by it. Three values can come back: `cowork`, `claude_code` and `chat_cowork_unified`. No other surface has plugin attribution, so `chat` and `office_agent` rows do not occur here.

**You want plugin session counts for Chat and Cowork unified.** Read `chat_cowork_unified_metrics.distinct_session_plugin_used_count` on the plugin row. It measures the same thing as its counterpart in `cowork_metrics` (distinct sessions in which the plugin was invoked), restricted to activity recorded while members had the feature on. Allow for null on aggregated rows or date ranges where the count cannot be computed, and for the object's absence where the feature is not available.

**You want artifacts per surface.** On `/artifacts`, the surfaces that create artifacts are the ones reported: `chat`, `claude_code`, `cowork` and `chat_cowork_unified`.

**You want chat projects per surface.** This split is unavailable. `/apps/chat/projects` has no product dimension and rejects `product` in either `group_by[]` or `filter[]`.

**You are reading an `office_agent` row.** Look in that row's `office_metrics` for its per-surface breakdown.